Changing models partway through work in Claude Code takes two steps within the running session, and the new choice applies right away. First, type the slash command shown below. Second, select a model, such as Claude Sonnet 5.5, from the menu that appears. The command that opens this menu is `/model`.

```
/model
```